Inventing even one word of a quote counts as fabrication under a Claude skill for drafting briefs, so missing record language is never filled in. The permitted options are an attributed paraphrase with no quotation marks, as in "Opposing counsel argued that X `[verify against record — Tr. p. __]`", or the placeholder `[verify exact quote — record cite pending]`. Each `[verify exact quote]` left in the draft must also be called out in the reviewer note. These instructions belong to `brief-section-drafter`, in the litigation-legal plugin of Anthropic's claude-for-legal repository.